`--event` is the flag of `ant beta:sessions:events send` that holds the event object the `ant` CLI sends to a Claude Managed Agents session. For a user message, the object's `type` is `user.message` and its `content` is a list of blocks. Below, the list has a single `text` block:

```bash
ant beta:sessions:events send \
  --session-id session_01JZCh78XvmxJjiXVy3oSi7K \
  --event '{type: user.message, content: [{type: text, text: "Summarize the benefits of type safety in one sentence."}]}'
```